**Ten minutes to a first generated document**

A developer with less than 10 minutes to spare can learn the full path from a Claude API request to a generated file. The path runs in order: check which Agent Skills exist, turn Skills on, send a request for a PowerPoint presentation, and get hold of the resulting file. The tutorial that walks through it is the Agent Skills API quickstart, titled "Get started with Agent Skills in the API."